**`assistantResponses` in Cowork content capture**

`assistantResponses` is a content capture value for Cowork's OpenTelemetry monitoring on Team and Enterprise plans. Content capture determines what content events carry in addition to metadata. By default, when it includes `assistantResponses`, Cowork captures model response text, which appears in the `response` attribute of the `assistant_response` event. It is not the only trigger: by default, model responses are also captured whenever user prompts are captured.